Someone holding a .docx or .doc file from Word, a .pdf, or a plain .txt file has a format that Claude can understand. The same is true of Markdown in .md, web markup in .html, and data saved as .json, .csv or .tsv. All of these appear together in the "Documents and text" category of the file types that Anthropic names on its Claude product overview page.